Jonas likes his server login to greet him with a question: his shell asks which project environment to load every time it starts. When he tries an SSH remote session in Claude Desktop on that server, setup fails with the card `Commands on <host> get no input`.

The code under **View details** is `[EXEC_NO_INPUT]`, and his startup question is the first thing to check. Shell startup files on the host, such as `~/.bashrc` or `~/.zshenv`, must not ask questions in non-interactive shells. Jonas edits his file so the question is skipped unless the shell is interactive.

A colleague who sees the same code but has no startup file that asks anything needs a different fix: the host's administrator has to let SSH commands receive input.